# Troubleshooting: stale settings and sign-in prompts in Claude Desktop managed by the Enterprise Admin Console

These entries cover Claude Desktop 3P when its configuration comes from the Enterprise Admin Console, which Anthropic hosts.

**One user isn't getting a change that was just saved.**
The app fetches changes at launch, after the device wakes, and roughly every 10 minutes by default while it runs. If that interval has passed, check whether the user's Claude sign-in has expired. An app with an expired sign-in stops downloading configuration changes and stops reporting usage analytics until the user signs in again.

**The app shows "Your sign-in has expired" or "Your session has expired".**
This is routine, because a Claude sign-in expires about once a month. Claude Desktop 2.42304.0 or later displays one of these two messages with a **Sign in again** button. A running app holds on to its current settings and conversations continue. At its next launch, the app asks the user to sign in.

**A removed user's app can't download the configuration at launch.**
This is expected after an administrator removes the user from the organization. The user gets back to standard Claude Desktop with **Return to Claude.ai sign-in**, or by choosing **Restart** on a **Restart required** prompt.

**A removed user's device still blocks other accounts.**
Removal doesn't lift that block. It stays until it ends or until someone removes it.

**A user wants to stop using the organization's configuration.**
They open the account menu and choose **Log out**.